`NoSchedule` is the effect of the taint placed on every sandbox node when self-hosted Claude Managed Agents runs on Kubernetes under `runc`, the standard container runtime. The full taint is `cma.anthropic.com/sandbox-node=true:NoSchedule`, and its job is to keep other pods off the node. A second safeguard sits in the RuntimeClass, the Kubernetes object that selects the runtime and nodes for sandbox pods. Its `scheduling` block has to be kept, or sandboxes can run beside your other workloads.